**What needs hand-editing after adding a fraud detector**

At most three places need a manual touch when a new detector file joins the fraud-detection skill of anthropics/healthcare. A developer adds a row to the `REFERENCE-DATA.md` table, updates the `ARCHITECTURE.html` grid and, when the detector can cite a reference-table row, extends ROW_SPECS in `source-row.js`. Everything else follows on its own. The sandboxed workflows get the roster through `referrals.index.json` meta, which `screen.js` writes, and COVERED_SCHEMES, NEEDS_JUDGMENT, LINKS and SCHEME are derived without editing. The file that discovers each new detector is `registry.js`.